An institute director oversees four groups that share little day to day: one sequences genomes, one measures proteins, one solves protein structures and one works with chemical compound data. He wonders whether a single research application would know enough about each field, and which of his people it is meant for.

Claude Science, Anthropic's application for the digital steps of research, ships with domain capabilities across genomics, single cell, proteomics, structural biology, cheminformatics and more. His four groups correspond to genomics, proteomics, structural biology and cheminformatics, all named on that list. Anthropic's Claude Science product guide gives the primary users as computational biologists, bioinformaticians, research scientists and PIs (principal investigators, who lead research groups), so the intended audience includes both the people who run analyses and the people who head the labs.